**Your request log shows reasoning that the model didn't use**

A logged request body may contain thinking blocks in older assistant messages even though they took no room in the context window and weren't billed. That happens once a user message other than a tool result follows them: the Claude API processes the conversation as if the blocks never existed. The mechanism is stripping of earlier thinking, the default for Claude Haiku 4.5. Claude Opus 4.1, Claude Opus 4, Claude Sonnet 4.5 and Claude Sonnet 4 default to it as well, on any platform that continues to serve them.